Spreadsheet interaction with Claude's computer use tool relies on fine-grained mouse control. The actions `left_mouse_down` and `left_mouse_up`, together with modifier-key combinations, are the means to select individual cells while Claude operates a desktop through screenshots, mouse, and keyboard. They do not guarantee first-try success: on supported models such as Claude Opus 5.5, complex spreadsheet operations might still require multiple attempts.